At a public relations agency, several account managers have each worked out a clever way of drafting client briefs with Claude, but everyone rebuilds it from scratch and nothing passes between teams. The agency's Claude Enterprise admin wants to know if this is the general pattern. The signal to check in Claude Enterprise analytics is skills and/or projects in use. It is a depth signal, meaning it measures how much members rely on Claude, and it shows whether work is compounding into workflows that others reuse. When it is low, the admin looks at the organization's governance posture and asks whether it is letting transformative work spread. He reviews the agency's governance choices with that question in mind, remembering that a low number shows where to look, not what the cause will be.